**Someone said cache pre-warming has a blind spot with thinking. Which setups does that affect?**

It affects traffic that uses extended thinking, requested with `thinking.type: "enabled"`. The Claude API accepts that setting only on Claude 4.6 and earlier models and on Claude Mythos Preview, so the gap is limited to requests on those models that turn it on.

The gap arises because a pre-warm, the `max_tokens: 0` request that fills the prompt cache ahead of real traffic, is supposed to carry the same thinking setting as that traffic. Combining `max_tokens: 0` with `thinking.type: "enabled"` returns `invalid_request_error`, so an exact match is impossible. Adaptive thinking, `{"type": "adaptive"}`, has no such conflict: send the same `thinking` and `effort` values in the pre-warm.